Smart reports, the Claude Enterprise feature that analyzes a team's use of Claude, have a defined purpose: helping an organization understand adoption and plan its investment in Claude. They come with an important warning. The reports aren't designed for evaluating individual performance or for making employment decisions, and they should not be used for either.